Where does a company's cash actually go? Lena, who writes a newsletter for income investors, needed to answer that for a firm her readers held: how much it spent repurchasing its own shares, how much it paid out to owners, and what that return added up to. The Daloopa plugin for Claude has a skill for this question, called capital-allocation. Its marketplace listing describes it as a "Deep dive into capital deployment, buybacks, dividends, and shareholder yield." Those four topics matched her outline. Capital deployment is how the company puts its money to use, buybacks are share repurchases, dividends are payouts, and shareholder yield concerns what is returned to shareholders. Lena chose capital-allocation over the plugin's valuation skills, dcf and comps, because her article was about the use of cash.